**Q: Do all Console Admin API keys get into Safety Cases, or just some? Is there a toggle?**

It depends on when the key was made. A Console Admin API key created while the Safety Cases API is available to your Claude Console organization can read that organization's Safety Cases and respond to them.

No toggle exists. These keys have no scopes to pick from, and the Safety Cases access can't be left out of a key created during that time, even one intended for something narrow like listing workspaces. The control you do have is over people: limit who can create an Admin API key and who holds one.